Four checkout steps, a cart, add-to-cart, vouchers, promo codes, login, register and account are among the forms on a StoreConnect storefront. Building them involves the Liquid form tag, the registered form names, and the fields that can be used. The StoreConnect Agent Skills plugin, available in the Claude marketplace, covers this material in its `storeconnect-forms` skill.